The application code of an open-source changelog generator now runs on version 1.x of the `anthropic` Python SDK, yet newcomers who copy the README example still get 0.x code. A reviewer also notices that a copied-in third-party library folder matches the upgrade searches. What counts as part of the job?

An upgrade from 0.x to 1.x edits more than SDK call sites, the places where code calls Claude. Tests are edited as well, and they must stay meaningful after the change. Docs and README snippets inside the agreed scope are updated, and so are notebooks inside it.

Two things are never touched: installed packages and vendored third-party code, meaning outside code copied into the repository. For this project, the README example and the tests get updated, and the copied library folder stays as it is.